**Trust policy for a Claude Tag AWS role**

The trust policy on a Claude Tag AWS role has one statement allowing `sts:AssumeRoleWithWebIdentity` from Anthropic's OIDC provider. Replace the account ID with yours, and set the `sub` value to your Subject prefix (shown in the Claude Tag console) followed by `*`. Both conditions must stay.

```json
{
  "Version": "2012-10-17",
  "Statement": [
    {
      "Effect": "Allow",
      "Principal": {
        "Federated": "arn:aws:iam::123456789012:oidc-provider/identity.anthropic.com/agents"
      },
      "Action": "sts:AssumeRoleWithWebIdentity",
      "Condition": {
        "StringEquals": {
          "identity.anthropic.com/agents:aud": "sts.amazonaws.com"
        },
        "StringLike": {
          "identity.anthropic.com/agents:sub": "wimse://identity.anthropic.com/org/org_01Hx7rQkPzT9sN3mVbJw2eYd/agent/*"
        }
      }
    }
  ]
}
```